After passing a JSON Schema to `query()` in the Claude Agent SDK, a developer needs to know where the validated data shows up. It arrives when the agent finishes, on the result message among the messages that `query()` yields. In Python that message is a `ResultMessage`, and in TypeScript it is the message whose `type` is `"result"`. Provided validation passed within the retry limit, the schema-matching data sits in the field named `structured_output`:

```python
print(message.structured_output)
```